**The Sheets and Whiteboards templates (beta)**

Sheets and Whiteboards are two beta templates for Claude artifacts. Sheets builds spreadsheets with Claude, with formulas across tabs, and lets people edit the same cells together. Whiteboards lets users think through ideas with Claude on a shared board. Both templates are on by default on Team plans. On Enterprise plans they stay off until an owner turns them on, under Templates in Organization settings > Artifacts.